Whenever Claude finishes answering in Claude Code, Priya wants the closing text saved to her work journal. Her script opens the conversation file and copies the last entry, yet now and then the journal shows an older message instead of the final reply.

The script is a hook, a command that Claude Code runs automatically at a lifecycle event and feeds with JSON on stdin. The `transcript_path` field does point to the conversation JSON, but the file may not yet include the current turn's most recent messages when a hook fires. For the turn's final assistant text, the right field is `last_assistant_message`, which the `Stop` and `SubagentStop` events provide. Priya's Python `Stop` hook becomes:

```python
import json, sys

data = json.load(sys.stdin)
with open("journal.txt", "a") as f:
    print(data.get("last_assistant_message"), file=f)
```